The default of the `streaming` setting on the `gateway` provider is off for two formats in self-hosted Claude Managed Agents: `bedrock-invoke` and `vertex-raw-predict`. A server that uses either format and leaves `inference.gateway.streaming` untouched gets replies that don't stream. That affects troubleshooting. If only long replies fail on such a server, the fix is to raise the read timeouts of the model gateway and its proxies to match `limits.model_call_timeout` (20 minutes by default).